The command `gcloud auth application-default login` is the step for authenticating with GCP (Google Cloud Platform), according to a reference answer in the evaluation set of the Claude Cookbook's Retrieval Augmented Generation guide (July 2, 2024):

```
gcloud auth application-default login
```

In the guide's recorded run, the pipeline's generated answer gave this exact command and added context about using the SDK and making requests afterward. The judge model, Claude 3.5 Sonnet, marked it correct.